**Should my MCP server be hosted or run on the user's machine? I'd like it listed in Claude's directory eventually.**

Host it. A remote MCP (Model Context Protocol) server is the recommended kind for a directory listing. "Remote" means it runs on infrastructure that you host and can be reached over the internet, and Claude connects to it from every Claude app.

The alternative is a local server, which runs on the user's own computer. To ship a local server for the Claude desktop app, you package it as a desktop extension with MCPB. Given that you want a directory listing, the remote option fits, and it also covers users on claude.ai, Claude mobile, Cowork, and Claude Code along with Claude Desktop.